"Restrict verified-domain connectors to your enterprise," a Claude Enterprise setting, blocks a supported connector when a verified-domain email address is used from a Claude account outside the organization. A person who hits this block should sign in to their organization's Claude account and make the connection from there. Anyone who has no Claude account in the organization should contact their admin for access.